At a property management startup, a Ruby service uploads inspection reports to the Claude API by passing their raw contents. The developer wants to state for herself what each upload is called and what kind of content it holds, but a bare string of contents gives her nowhere to say so.

The Anthropic Ruby SDK has a wrapper for this, `Anthropic::FilePart`. It takes the contents as its first argument, along with `filename:` and `content_type:` keywords, and lets the caller control the file name, the content type, or both. The wrapped object is then passed as the `file:` argument of `anthropic.files.upload`.

```ruby
anthropic = Anthropic::Client.new

file = Anthropic::FilePart.new(File.read("/path/to/file"), filename: "/path/to/file", content_type: "...")
file_metadata = anthropic.files.upload(file: file)

puts(file_metadata.id)
```

She replaces the placeholder `"..."` with the report's real content type and supplies the name she wants.